**Threshold versus on-demand compaction: same input to the summarizer?**

*Migrating from one to the other and keeping our custom instructions. I assume both summarizers read the same material.*

They differ on earlier thinking. On Claude models with preserved thinking, threshold compaction with custom instructions leaves earlier thinking out of what gets summarized. On-demand compaction (beta `compact-2026-09-04`, requested with `"compaction": {"type": "summarize"}`) hands its summarizer the whole conversation, earlier thinking included, and that holds with the server's prompt or with your own `instructions`. When you move your text over, note that on-demand `instructions` replace the server's summarization prompt whole, so they must ask for text only and no tool call.